**The agent holds the model setting**

The agent is where a Claude Managed Agents model is configured, and the environment has no part in that choice. This applies to self-hosted sandboxes (beta), where a `self_hosted` environment sends tool calls to infrastructure you control. Every Claude model available in Managed Agents works with them, including `claude-opus-5-6`, `claude-sonnet-5-6` and `claude-haiku-5-5`. Picking a self-hosted environment therefore does not narrow the list of usable models.